The per-minute figures published for Claude Fable models on the Claude API, such as 500,000 input tokens for Fable 5.2 at the Start tier, leave out three models that are pooled elsewhere. A team estimating capacity for those three has to treat them as one group with separate limits, shared among its members. The group consists of Claude Mythos 5.2, Claude Mythos 5.1, and Claude Mythos 5.